**Design note: content marking in a product built on Claude Platform**

*Context.* Anthropic has signed the EU AI Act's Article 50(2) Code of Practice on Transparency of AI-Generated Content. Supported Claude models mark output in two ways: an imperceptible watermark embedded in generated text, and Content Credentials, which are signed provenance metadata following the C2PA open standard, attached to supported file types.

*Responsibility.* A team that deploys Claude in its own product should independently assess what Article 50 requires of its products and services. Anthropic's stated goal, consistent with its commitments under the EU Code, is to support builders in meeting their own transparency obligations. It says that it will share technical guidance on its marking and detection approach as that guidance becomes available.

*Model and sampling settings.* Six models come with a condition on the text watermark: Claude Opus 4.6, Claude Opus 4.5, Claude Opus 3, Claude Sonnet 4.6, Claude Sonnet 4.5 and Claude Haiku 4.5. If a request to one of them uses a non-default `temperature`, `top_p` or `top_k`, the resulting text may not reliably carry a detectable watermark. A design that tunes these parameters on those models should not assume the watermark is present.

*Platform, feature and file type.* Output may have no detectable mark when it comes through a platform, feature or file type where that marking type isn't supported. Supported models carry text watermarks when accessed through AWS, Google Cloud or Microsoft Foundry. Content Credentials are added when Claude creates a file, so they apply only where Claude's file generation features are offered: the Claude apps and Claude Platform (API), including Claude Platform on AWS and Claude in Microsoft Foundry. List the platforms and file types that the product uses, and note which marking type applies to each.